**Status labels in MCP SDK repositories**

The status labels `needs confirmation`, `needs repro`, `ready for work`, `good first issue` and `help wanted` record where an issue stands in a Model Context Protocol (MCP) SDK repository. Maintainers pick one of the five for an issue. The names are fixed: every MCP SDK repository must use them exactly as written. They belong to the issue triage labels required under the MCP SDK tier system, alongside the type labels and the priority labels.